An in-house employment lawyer finds a way to reach her matter files from Claude and wants to use it this week. Before she tries, she asks her IT contact what must already be in place.

The plugin she found is Mitratech Legal, listed in the Claude marketplace, and its listing names two requirements. The organization needs Mitratech TeamConnect with the ARIES™ module. It also needs an MCP server, and that server is set up by the user's ARIES administrator. Her IT contact therefore has two things to check: whether their TeamConnect includes ARIES™, and whether the ARIES administrator has set up the server. The setup steps are at docs.aries.ai/claude, which is the address to pass to the administrator. The lawyer then signs in with her own TeamConnect account.